Ninety days without any activity can cost a research group its discount on Claude. Anthropic wants discounted seats to reach active researchers, so an idle group on the Claude Team plan for scientists may be moved back to standard Team pricing after that period. The workspace admin receives an email from Anthropic ahead of any such move.